**Changing a redirect URI after launch, with invoiced billing**

Editing the homepage or a redirect URI of a live Linked billing app ordinarily makes the Claude Console check the app's domains, and changing even a local redirect URI sends the app to review. For an organization that Anthropic invoices for API usage (invoiced billing, no prepaid credits), none of that follows an edit, and there is nothing to confirm. In the Claude Platform OAuth beta, the edit is saved with a single click on **Save changes**.